**Q: I read through the `/architecture` skill in Anthropic's Engineering plugin and it seems to hand off the deeper methodology, such as how to analyze scalability, to some other skill. Am I reading that right?**

Yes. The `/architecture` skill, in the Engineering plugin of the anthropics/knowledge-work-plugins repository, refers to a separate skill named `system-design` for detailed frameworks. It names three areas that those frameworks cover: requirements gathering, scalability analysis and trade-off evaluation. The `/architecture` skill itself supplies its three modes (creating an Architecture Decision Record, evaluating a design, and system design), the ADR output template, its connector steps and a few tips for users.